Seasonal staff come and go at a ski resort operator, and each spring someone spends a day clicking through Claude Enterprise to take departed instructors off the roster and cancel invitations that nobody accepted. A developer wants a script to do it.

Admin API user management handles this through two scopes on an Enterprise Admin API key. With `read:members`, the script lists and looks up members and invites, and reads roles along with their permissions. With `write:members`, it removes members, withdraws or creates invites, changes a member's role, and signs members out everywhere, a capability that is in beta.

The script needs both: `write:members` does not cover the read endpoints, so a key holding only that scope cannot first list who is there. Only the primary owner can select these scopes.